The unified Claude experience, announced on September 16, 2026, leaves it to Claude to figure out what a task needs, according to Anthropic. As a result, what Claude Cowork (built for bigger work) and Claude Design (built for visual work) can do is available from any conversation. Those capabilities come with the context, skills, and connectors the user already has.